Monday mornings flood a payroll provider's support assistant with questions, and the operations lead has long counted on a capacity commitment with Anthropic to get through them. The assistant runs on Claude Opus 4.7, and an upgrade to `claude-opus-5-6` is on the roadmap.

That commitment is Priority Tier, and it shouldn't figure in the new plan. Anyone who holds a Priority Tier commitment and runs Claude Opus 4.8, 4.7, 4.6, 4.5 or 4.1 has to plan capacity for Claude Opus 5.6 without Priority Tier. The lead therefore sizes the Monday peak again with the commitment left out, and shifts heavy Claude API traffic across gradually.

The migration checklist for Claude Opus 5.6 doesn't carry this item for Claude Opus 5.5, Claude Opus 5, or the Sonnet starting models (Claude Sonnet 5, 5.5 and 5.6).